The 2026 State of AI Agents Report calls four functions ideal proving grounds for AI agents: software development, customer service, marketing and sales, and supply chain, logistics and operations. Its reasoning is that they involve high-volume repetitive work, require fast iteration cycles and have clear performance metrics that make return on investment (ROI) measurable. Between 44% and 57% of respondents expected the biggest impact in each, a closeness that the report says suggests multiple viable entry points rather than one dominant use case.